**I put the current time and working directory in my agent's system prompt. Where should they go if that breaks thinking?**

On Claude API models with preserved thinking (earlier reasoning is checked against the conversation that produced it, as on Claude Fable 5.2), take facts that vary by session or request out of both `system` and the opening message. That covers date and time, the user or account line, working directory, environment, instruction files that only you control, feature flags, and model and client version.

State them once, either in the first user turn or in a `role: "system"` message appended after it. From then on, send only what changed, as a new message at the end:

```json
{"role": "system", "content": "Primary working directory: /repo/worktrees/x (was /repo)"}
```

The original announcement stays untouched in the history.